"Use caution before running this prompt." is how a notice begins that can show above Claude's message box. It can appear when Claude has placed text there from the view of an MCP App, meaning a rendered copy of that app's UI. Text that the user was already drafting is protected in this situation, since Claude overwrites an existing draft only with the user's agreement. Developers meet both behaviors when their app sends Claude a message with `app.sendMessage`.